You may see file changes reported for a Claude Code prompt in which the only modification came from a shell command. This happens when the command altered a file that Claude had edited earlier, because changes to such files are counted no matter what produced them. The count appears beneath each prompt in the rewind menu, the list of your session's prompts that `/rewind` opens.